**Worked example: one gambling ad, two states, two verdicts**

The Claude Cookbook guide "Content policy enforcement with Claude" (August 13, 2026) uses a synthetic ad from the fictional brand BetPeak and an invented policy, which is illustrative and not compliance guidance. One clause says that gambling creatives in New Jersey must show the 1-800-GAMBLER helpline.

Extraction runs once. In Python, `extract_fields(submission, schema, active.get("derived_fields", {}), image_path=img_path)` reads the ad's copy, targeting metadata and image together and returns typed `fields`. They included `ad_category: "gambling"`, `age_gate_shown: 21` and `disclaimer_text: "Gamble Responsibly."`.

The verdict is then a plain function call over the rules of the active ruleset, the fields, and a context dict describing the placement:

```python
evaluate(
    active["rules"],
    fields,
    {"country": "US", "state": "NJ", "channel": "display", "advertiser_tier": "managed"},
).explain()
```

Each rule has an `id`, an `action`, a `when` condition and optionally a `scope`. Placement keys like `state` go in `scope` and are rejected by the validator in `when`. For New Jersey, the scope of `5.1_nj_gambling_helpline` holds and the rule fires:

```
DECISION: BLOCK
  ✗ [block] 5.1_nj_gambling_helpline
      scope:
        T  all:
          T  state eq 'NJ'  (actual: 'NJ')
          T  ad_category eq 'gambling'  (actual: 'gambling')
      T  any:
        F  disclaimer_present eq False  (actual: True)
        T  not:
          F  disclaimer_text regex '1-800-GAMBLER'  (actual: 'Gamble Responsibly.')
```

A disclaimer was present, but its text didn't match the helpline number. The explanation names the fired rule's clause, sets expected against actual for every assertion, and also lists the out-of-scope rules.

With `"state": "CA"` and the same `fields`, the decision was APPROVE, and `5.1_nj_gambling_helpline` moved to the out-of-scope list. That second verdict needed zero model calls.